Owen, a program coordinator at a media company, needs a plan that busy colleagues can read at a glance. Long paragraphs have not worked, and he wants to know what layout he will get from Anthropic's product-management plugin.

The plugin's roadmap-update skill tells Claude to use a clear, scannable format and notes that tables work well for roadmap items. It specifies five text status labels: **Done**, **On Track**, **At Risk**, **Blocked** and **Not Started**. A made-up excerpt for Owen's team might read:

| Item | Status | Owner |
|---|---|---|
| Podcast search | **On Track** | Mei |
| Comment tools | **Blocked** | Raj |
| New homepage | **Not Started** | Ola |

The skill's workflow also asks for a one-line description, a target timeframe or date and key dependencies for each item. Owen starts it with `/roadmap-update` followed by a description of the update.